mcp-proxy and cloudflared are the two core containers in the stack built by Anthropic's mcp-tunnels plugin. The first is Anthropic's proxy: it terminates inner TLS with a certificate the user controls, validates upstream IPs and routes by hostname. The second is the tunnel agent: it connects outbound-only to the Anthropic tunnel edge and shares the network namespace of the proxy.